**Q: I'm new to the Claude API. Before I write any real code, can someone show me a command-line request that fetches my organization's Claude Code usage?**

This curl command calls the beta Claude Code Usage Report endpoint, which returns daily aggregated metrics for Claude Code users:

```bash
curl -G https://api.anthropic.com/v1/organizations/usage_report/claude_code \
    -H 'anthropic-version: 2026-10-21' \
    -H "Authorization: Bearer $ANTHROPIC_API_KEY" \
    -d 'starting_at=2026-07-01'
```

The `-G` flag makes curl send a GET request and attach the `-d` value as a query parameter. That parameter, `starting_at`, is required and names the single UTC day you want, here July 1, 2026. The `Authorization` header carries your key as a bearer token, read from the `ANTHROPIC_API_KEY` environment variable. The `anthropic-version` header, set here to `2026-10-21`, is optional for this endpoint.